From Google Cloud, a developer at a weather-data company needs to reach Claude's Console to file an application for the internal forecast-commentary tool. He can deploy code to the project, but nobody has granted him anything Claude-specific.

His tool runs on Claude Models on Google Cloud (Anthropic managed), where applying for Enterprise Frontier Safeguards (EFS, in beta) has two prerequisites. The first is `roles/claude.admin` on the Google Cloud project whose Claude organization is applying; this role is what lets him open the Console from Google Cloud. The second is the Organization Admin role in each Claude organization that his company has already linked in the Verification Portal, Anthropic's site for applying to programs. His request to the cloud team should name `roles/claude.admin` and the exact project, then list any linked organizations where he lacks Organization Admin.